Computer use has non-beta status on every listed platform for six Claude models: Opus 5.5, Opus 5, Opus 4.8, Sonnet 5.5, Sonnet 5 and Haiku 5.5. The tool lets Claude run a desktop through screenshots, mouse actions and keyboard input. The full platform set is the Claude API, Claude Models on Google Cloud (Anthropic managed and Google managed), Microsoft Foundry (hosted on Anthropic and hosted on Azure), Amazon Bedrock, Amazon Bedrock (bedrock-runtime) and Claude Platform on AWS.